**Q: We're about to enable the browser that's built into Claude Desktop. Any new firewall entry?**

Add `releases.claude.com`. In Claude Desktop on third-party (3P), the built-in browser is turned on by setting `builtinBrowserEnabled` to `true`, and it then needs `releases.claude.com` for its site safety check.

Allow the hostname on your perimeter firewall, the corporate network control over what the device can reach, for HTTPS on port 443. You may already have the entry: `releases.claude.com` is also where the app reads its update feed when `updateViaUpdatesHost` is `true`.